Telemetry destinations can be added, changed or deleted in three ways, as listed in Anthropic's Claude changelog on December 16, 2026. The first is the OpenTelemetry settings in the Console. The second is the ant CLI, a command-line tool, signed in as an admin with `ant auth login --admin --profile otel-setup`. The third is a service account's `org:admin` token. API keys, Admin API keys among them, are not on this list, since they can only view and test destinations.